A website builder generates page components with Claude Sonnet 4.6, and customers wait longer than the developer expected. The requests carry only a model, a token limit and messages.

Claude Sonnet 4.6 defaults to `high` effort, so setting effort explicitly avoids surprise latency. Effort is the Messages API control for how many tokens Claude spends. The recommended level is `medium`, the best balance of speed, cost and performance for most applications, including code generation, agentic coding and tool-heavy workflows. With the Python SDK:

```python
client = anthropic.Anthropic()

response = client.messages.create(
    model="claude-sonnet-4-6",
    max_tokens=4096,
    messages=[{"role": "user", "content": "Build a pricing table component"}],
    output_config={"effort": "medium"},
)
```

On Claude Sonnet 4.6, `low` fits high-volume or latency-sensitive chat and non-coding work, `high` fits complex reasoning, and `max` delivers the highest capability with unconstrained token spending.